Before approving a new tool for her team's laptops, an IT administrator at a game studio asks two questions: what software will actually be started, and on which machine? An engineer has asked to link Claude Code to the studio's monitoring.

For the Grafana (self-hosted) plugin in the Claude marketplace, both answers are stated in the listing. The plugin runs the official `grafana/mcp-grafana` Docker image, which is the Grafana MCP server. The listing's included Grafana component is labeled "Runs on your computer", so the server runs on the engineer's own machine, locally in Docker. The administrator therefore needs to make sure Docker is available there, since the plugin requires it, along with a Grafana service account token.